The Zoom Probe SDK, with its `Prober` and `Reporter` classes, runs in the user's browser. In the architecture model from the probe-sdk skill of the Zoom plugin for Claude, it works through three parts. The first is the media APIs, used for permissions and devices. The second is a renderer path, which can be a video tag, WebGL, WebGL2 or WebGPU. The third is a network probing runtime, made up of JS/WASM plus a domain endpoint.